A finance operations manager at a private fund spends every close juggling ledger matching, chasing mismatches, estimating unpaid expenses and checking investor statements. She wants to know whether Claude has a packaged set of tools aimed at that kind of work rather than general help.

The Claude plugin marketplace lists one called Fund Admin, at claude.com/marketplace/plugins/fund-admin. Its listing describes it as "Fund administration and finance ops skills: GL reconciliation, break tracing, accruals, roll-forwards, variance commentary, NAV tie-out." GL means general ledger, and NAV means net asset value. Those six areas line up with the chores on her list: reconciling the ledger, tracing the breaks that reconciliation turns up, scheduling accruals, rolling account balances forward, explaining variances and tying investor statements to the NAV. The Fund Admin page has an "Add to Claude" link.